**Another team at my company already uses self-hosted Claude Managed Agents. Do I have to request access again for myself?**

That depends on whether you belong to the Claude Console organization that has access. If you are a member of it, sign in to the Claude Console at https://platform.claude.com and switch to that organization. After switching, reload the page about self-hosted Claude Managed Agents that you were viewing. If you don't belong to an organization that already has access, the way to request access to self-hosted Claude Managed Agents is to contact your Anthropic account team.